Wrapping a `text` block in a `search_result` block does not exempt it from the citations check in the Claude Messages API. If the block sits in a `user` message and its `citations` array has entries, the request fails with a 400 error, nested or not. This behavior arrived with API version `2026-10-21`, so code that sends `anthropic-version: 2026-10-21` should not include populated `citations` arrays on `text` blocks in `user` messages.